Deciding between a quick code change and a comprehensive architectural review is easier once a developer knows whether the slowdown is algorithmic, structural or configuration-related. A traditional profiler shows only where time goes, while Anthropic claims that Claude explains the cause and the fix. For that reason, its October 2025 article "Optimize code performance quickly" advises pasting short snippets into Claude.ai ahead of building any profiling environment or benchmark suite.